A consultancy installs a meeting-notes agent product for three clients: one on AWS Secrets Manager, one on HashiCorp Vault, and one on Google Cloud Secret Manager. Its engineer hoped to write a single runbook step, "attach the permissions file," for every self-hosted Claude Managed Agents server.

That step fits two of the three. The files are in the `iam/` directory of the release archive.

For AWS Secrets Manager, replace the placeholders in `aws-secrets-manager-policy.json`. For HashiCorp Vault, replace the placeholders in `hashicorp-vault-policy.hcl`. In both cases, attach the finished policy to the identity that the server runs as.

The Google Cloud client needs different wording in the runbook. Open `gcp-secret-manager-role.yaml` and run the commands written in its comments.

On every install, the server should have one identity, confined to the name prefix reserved for it. After any policy change, run `cma-server validate-store` to confirm that the setup works.